A video producer named Lena generated a large volume of files with Claude this month. Her attempt to package her data for a new workstation fails with "This export is over the import limit of 20 GB or 5,000,000 files," and the dialog shows no **Shorten date range** option.

For this case in Claude Desktop on third-party (3P), she deletes sessions from the last 30 days that she no longer needs, then exports again. The order matters, because deleting a chat also deletes the live artifacts (interactive pages), designs, and slide decks made in that chat. Before removing anything, Lena saves a copy on the old device of each live artifact, design, or deck she still needs.

If she would rather move all her sessions, she asks her administrator to copy her data to the new device.